The desktop app began behaving differently across a research lab on Tuesday, and its administrator, Noor, suspects that someone saved new settings. The lab runs Claude Desktop on a third-party provider (3P), managed from the Enterprise Admin Console. She exports the audit logs, searches the file and finds no trace of the change.

For a 3P organization like hers, the exported audit log file leaves out some administrator changes. Examples are new API keys and saves of the Claude Desktop configuration and permission policies. The place that records these changes is the Compliance API's Activity Feed.

Timing matters here. The Activity Feed records them starting when the Primary Owner turns on the Compliance API switch. If the switch was off on Tuesday, that save falls before recording starts, so Noor should ask the Primary Owner to turn it on for later changes.